**"Stopped an OAuth request" in Claude Code**

`Stopped an OAuth request` is Claude Code's message for an OAuth request to an MCP server that it halted because an OAuth endpoint redirected it. The message has two forms. One names the address the request was redirected to, and the other reports more than 5 redirects:

```text
Stopped an OAuth request, which can hold secrets: https://auth.example.com redirected it to https://other.example.com. Ask the owner of https://auth.example.com to remove that redirect.
Stopped an OAuth request: https://auth.example.com redirected it more than 5 times. Ask the owner of https://auth.example.com to fix those redirects.
```